**Q: What do `INVALID_PARAMETERS`, `NOT_SUPPORTED` and `INTERNAL_ERROR` mean in a Zoom App?**

All three are common Zoom Apps SDK error codes from `config()` and API calls, and the Zoom plugin in Anthropic's knowledge-work-plugins repository lists a meaning and a fix for each.

`INVALID_PARAMETERS` means the arguments have the wrong format, so check the API docs for the correct parameter shape.

`NOT_SUPPORTED` means the API is not available in the current context. Check the running context and `unsupportedApis`; the object returned by `config()` exposes these as `runningContext` and `unsupportedApis`.

`INTERNAL_ERROR` signals a failure inside the SDK itself. Retry the call and check the Zoom client version, which `config()` reports as `clientVersion`.